**The worked example that fixes unmarked quotation**

Unmarked quotation is the reproduction of a document's passages in a summary without showing them as quotes. Claude Fable 5.1 does this more often than Claude Fable 5 when summarizing documents. The remedy is a single complete example of a correct response, added to the system prompt. It has three parts:

1. the user's request
2. the response
3. a sentence explaining why the response is correct